**Give me the checklist for installing an MCP tunnel by hand with Docker Compose. No federation, no automation.**

For MCP tunnels on Claude Platform (research preview), the install without programmatic access starts from a Console-created tunnel and takes six steps:

1. Copy the tunnel token and domain from the tunnel detail page in the Claude Console.
2. Scaffold with `mkdir -p mcp-tunnel/{data,config}`, `cd` into `mcp-tunnel`, and generate a CA and server certificate with `openssl` (1.1.1 or later).
3. Register the CA certificate in the Console.
4. Write `config/mcp-proxy.yaml`.
5. Write `docker-compose.yaml`, which holds only `cloudflared` and `mcp-proxy`, plus an optional sample MCP server.
6. Run `docker compose up -d`.

Export `TUNNEL_DOMAIN` in step 1, because the certificate commands and the proxy config both substitute it.